A custom harness built from anthropics/cwc-long-running-agents differs from Claude Code's built-in `/goal` command in what drives it and who grades it. The loop is run by the repo's primitives together with a loop the developer writes. The judgment of "done" comes from the developer's own `agents/evaluator.md` subagent with the developer's prompt, whereas `/goal` relies on a separate fast model checking a condition. A harness of this kind works in Claude Code, headless, or in the Agent SDK.